Best-effort cache hits are what prompt caching delivers inside the Message Batches API. The feature, which reuses prompt content marked with `cache_control`, does work in batches. However, asynchronous batch requests can be processed concurrently and in any order, so a hit is not guaranteed for any given request. Placing identical `cache_control` blocks in every request of the batch improves the odds.